A developer who needs a list of the Zoom Mail API's endpoints can find one inside a Claude plugin. The list mirrors Zoom's official API Hub OpenAPI document for Mail and serves as an endpoint inventory. It lives in the partner-built Zoom plugin, which helps plan, build and debug Zoom integrations and is published in Anthropic's knowledge-work-plugins repository on GitHub. Within that plugin, the rest-api skill holds the inventory as `references/mail.md`.